Network command approval is a Claude Code safeguard in the Manual permission mode. Commands such as `curl` and `wget` prompt by default, and most tools that make network requests also need approval by default. The user can approve once or add an allow rule like this one:

```
Bash(curl *)
```

Adding the commands to `permissions.deny` stops Claude from running them. A deny rule matches the command only as written, so network enforcement that doesn't depend on the command text requires sandbox network isolation.